A person on Claude Pro, Max, or Ultra who has used up the plan's included usage does not have to stop working. Anthropic offers these individual subscribers a way past the block: further use of Claude is charged by consumption, at the standard rates of the API. This pay-as-you-go option for paid Claude plans is called usage credits.